A trial's timeliness and its expected payoff each get their own paragraph when Claude drafts a protocol's rationale. Timeliness rests on recent developments (a new intervention, new disease understanding, recent FDA guidance) and on preliminary support (preclinical data, pilot studies, similar trials). Payoff means the contribution to the field, the effect of results on clinical practice or regulatory decisions, and the later research made possible. The clinical-trial-protocol skill in Anthropic's healthcare plugin labels these paragraphs "Why This Study Now" and "Study Impact".